Copywriters using an ad-campaign tool on Claude Opus 5.5 ask for a way to begin next quarter's campaign "already knowing" how the last one was reasoned through. The developer copies the old reasoning blocks into a fresh chat with a new brief.

The Claude API refuses that on Opus 5.5. Under preserved thinking, a `thinking` block is bound to the `system` prompt, `tools` and messages that preceded it, so reasoning cannot be carried into a new conversation. A foreign block fails as `kind=unrelated` / `pattern=foreign_prefix`.

Two designs work. A branch that replays the history unchanged up to the fork keeps its thinking, which suits trying a second tagline from turn six of the same campaign. Anything else starts from a summary: next quarter's chat opens with a plain user message describing the earlier decisions, and includes no old thinking.